Adaptive thinking hands two decisions to Claude: whether to think at a given moment, and how much. It is the recommended mode for the Claude 4.6+ models, namely Fable / Mythos 5/5.1/5.2, Opus 4.6+ and Sonnet 4.6+. The Claude API Java SDK represents the mode as `ThinkingConfigAdaptive`. Since the request builder overloads `.thinking(...)` for that exact type, the built object goes in as is, without manual wrapping in a union type.

```java
import com.anthropic.models.messages.ThinkingConfigAdaptive;

.thinking(ThinkingConfigAdaptive.builder().build())
```